# Cost Review: Why Each Answer from the Appliance Help Desk Grew Expensive

**System.** A support agent on Claude Managed Agents (beta) answers customers' appliance questions one at a time, citing passages from the manuals.

**What happened.** The product brief stressed accuracy repeatedly. The team responded with two additions: a checker agent on the roster (the set of agents the main agent may delegate to) that graded each reply, and a client loop that opened a second session to ask for another answer. Nobody had asked for either.

**Finding 1: the checker.** An agent that takes questions singly should work out each answer itself, without extra solvers, checkers, voters or auditors redoing or grading it. A checker remains legitimate when it is explicitly requested, provided that its added cost on every answer is stated.

**Finding 2: the client loop.** A re-check loop, another session or another model call that checks, votes or asks again is a second pass. Each such pass multiplies the cost of every answer, and strong wording about accuracy does not change the advice against it.

**Actions taken.**

1. Both additions were removed.
2. A check that calls no model was added: application code confirms that every cited quote appears word for word in the manual. A failing answer goes back to the same session, a few times at most.
3. The agent received the manuals and tools that it had lacked.
4. Its `system` prompt now tells it to check its own work before replying.
5. Effort was raised above the model's default with `model: {"id": ..., "effort": ...}`.

**Note for later.** If the agent moves to Claude Fable 5.2 or Claude Mythos 5.2, effort goes above `high` only where a gain has been measured.